A software buyer at a life sciences company already runs her teams on one vendor's applications and is asked which underlying model sits inside that vendor's new AI offering. If the vendor is Veeva, the answer is Anthropic's Claude. On Anthropic's Claude for Life Science Teams page, Veeva says: "Veeva AI is industry-specific agentic AI that leverages Veeva's deep applications, data, domain expertise, and Anthropic's Claude." Veeva AI therefore draws on four ingredients. Three come from Veeva itself, namely its applications, its data and its domain expertise, and the fourth is Claude. Veeva says this combination allows it "to bring the transformative promise of AI to life sciences at scale." She can report that Veeva describes the product as agentic and specific to its industry.